An HR manager admits during setup that he has no law degree, and he expects half the tool to be locked as a result. What actually changes for him?

Under the `cold-start-interview` skill of the litigation-legal plugin (GitHub repository anthropics/claude-for-legal), no feature is removed. When a user identifies as a non-lawyer, with or without attorney access, the skill has Claude explain once, not on every output, that every feature remains available: research, review, drafting and tracking. One thing that does change is framing. Outputs are presented as research for attorney review, not as verdicts. Instead of "GREEN — sign it," the user gets "here's what I found and here are the questions to ask before you sign." The skill's script calls that "more useful than a green light you can't be sure of."